`error.type: "max_workflow_runs_error"` arrives in a `workflow_run.error` event when a Claude Managed Agents (beta) session refuses to start another dynamic workflow run (an agent-started job spread over many threads). By default a session can hold 10 runs open at once, and idle runs count. At that limit the agent's tool call gets an error and no run is created, so the event has `workflow_run_id: null`. The limit covers only runs open together: over a session's life there is no limit on the number of runs.